**Q: For a 15% growth rate in a financial model, I just store 15 and apply a percent format, right?**

No, that would display as `1500.0%`. For financial models, Anthropic's xlsx skill formats percentages as `0.0%` and stores them as fractions. Under that format, the stored value `0.15` renders as `15.0%`, while a stored `15` renders as `1500.0%`. Your growth rate cell should therefore hold `0.15`.

The skill treats this as a default convention for financial models. It gives way when the user says otherwise or when the existing file already does something different.